The token issuer for a self-hosted Claude Managed Agents deployment is the server itself. On the hosted service, Anthropic signs workload authorization grants; that feature isn't available when you self-host. An application that relied on those grants replaces them by having its own server sign a token for each agent.